With a board meeting tomorrow, Henrik needs slides on the bakery chain's third quarter. His habit is to ask Claude for bullet points and retype them into PowerPoint by hand, because he doesn't know a command that produces the file itself.

No command is needed. Anthropic provides built-in skills to all Claude users, a skill being specialized knowledge and a workflow that Claude can draw on. They include enhanced Excel spreadsheet creation and manipulation, professional Word document creation, PowerPoint presentation generation, and PDF creation and processing.

The condition is that "Code execution and file creation" is on. Claude then determines from the request which skill is relevant and uses it automatically, with no explicit invocation. Henrik types "Create a PowerPoint presentation about Q3 results," and Claude uses the PowerPoint skill.